A team that wants Claude Code to share one understanding of its project, including how the system is structured, which conventions apply and which commands to run, can usually manage with a single markdown file. Placing it in the repository root scopes it to that project, and checking it into git extends the benefit to every teammate. This primary instruction file is `<repo-root>/CLAUDE.md`; for most teams, no other `CLAUDE.md` is necessary.